**Comparison: one flaw at Level 1, a project at Level 2**

Anthropic presents its "Claude for Security Leaders, Level 2" workshop as a step up in scale from Level 1.

| | Level 1 | Level 2 |
|---|---|---|
| Scope | One flaw | A bigger project for Claude: a threat model, a realistic scanner backlog, fixes, and a hunt for every other place the same flaw lives |
| Where fixing ends | A draft fix | Findings fixed with tests and pull requests |

Fixing shows the contrast clearly. Level 1 attendees carried a flaw from scan to a draft fix. The Level 2 exercise called "fix with proof" yields three things: a failing test, a drafted patch that a separate agent reviews, and a pull request that a person approves. According to Anthropic, attendees take away a fix workflow that ends in a tested, reviewed pull request.

Level 2 also puts a threat model in charge of scanning. Attendees begin with a threat model for the workshop's practice app and correct its mistakes about trust. A demo then shows what changes on a rescan. The matching takeaway, Anthropic says, is a threat model that attendees can correct and reuse on every scan.

The remaining takeaways that Anthropic lists for Level 2 are a repeatable way to check, rank and assign a scanner backlog, a sample Semgrep rule to adapt for one's own code, and a ranked list of every place the flaw lives in the practice app.